**Q: I have dozens of MCP event subscriptions. How do I pass them all in one `events/poll` call?**

You can't. Under SEP-3415, the Model Context Protocol (MCP) Events extension proposal created 2026-10-05, each `events/poll` or `events/stream` request carries exactly one subscription, which is an event name plus its arguments. The protocol has no batching, so dozens of subscriptions mean dozens of requests. The design treats batching as a transport-level concern and relies on HTTP/2 multiplexing, which makes a request per subscription cheap. If your client has many subscriptions and runs over HTTP/1.1, expect to coalesce at the transport and not in the protocol.